**Q: Bundling several clicks into one tool call sounds like a free speedup for my Claude computer use agent. What's the catch?**

The catch is compounding error. Anthropic's May 13, 2026 article describes batch tools (`computer_batch` and `browser_batch`, which run a list of sub-actions in one call) as an experimental tradeoff. The gain is that N mechanical actions take a single round trip instead of N, which Anthropic says meaningfully reduces wall-clock time and output token spend on long-horizon tasks. The risk appears when action 2 depends on visual state that action 1 changed. If action 1 misses, the rest of the batch runs on stale assumptions, and the agent can drift without ever seeing a screenshot of the actual state.